`new Client(apiKey: 'your-api-key')` constructs the Anthropic PHP SDK client with an explicitly supplied API key. The form is reserved for situations in which a specific key must be injected. In other cases, including local development with Claude Managed Agents, the no-argument `new Client()` is preferred; it resolves credentials from `ANTHROPIC_API_KEY`, `ANTHROPIC_AUTH_TOKEN` or an `ant auth login` profile.

```php
use Anthropic\Client;

$client = new Client(apiKey: 'your-api-key');
```